When you want a session in a different environment while working behind Claude Code's self-hosted Agent Proxy, open claude.ai/code and start it yourself. If Claude attempts it from within the session, for instance by trying to start one in an Anthropic-hosted environment, Anthropic can refuse that call to a built-in session tool. Such a refusal is recognizable by an error that contains both `nothing was done` and `behind your organization's agent proxy`.